An organization can decide alone which domains Claude Code's sandboxed commands may reach. Under this lock, the allow entries that count are the managed ones, for example managed `allowedDomains` values and managed `WebFetch(domain:...)` allow rules, and anything not allowed is blocked automatically. The `WebFetch` tool keeps following its permission rules, since by default it doesn't consult the lock. To enable it, set `sandbox.network.allowManagedDomainsOnly` to `true` in managed settings, the only place it belongs. Its default is `false`.